**Q: Steps 7 and 8 of `rfq-to-quote`: which file?**

That is `reference/design-step.md`. In the `rfq-to-quote` skill of the Claude for Manufacturing plugin, Claude loads it for steps 7 and 8, and it covers four things: the design paths, the build, the integrity check and Gate 3. The paths are the ways step 7 produces an internal estimating model: C2 from the drawing, B from a prior part's model saved as new, A from text specs as a ROM (budgetary, never a firm quote), and C1 from a STEP file. The integrity check runs before and after every CAD step. Gate 3 is one of the chain's four approval gates.